A small vendor sells a spend-tracking dashboard. Some customers run Claude through a Claude Console organization, others through Claude Enterprise, and the developer is bracing to write two separate connectors.

One is enough. The beta Usage and Cost Analytics API on Claude Platform serves both organization types with the same endpoints, parameters, and response fields: `GET /v1/organizations/analytics/usage` for token and request counts, and `GET /v1/organizations/analytics/cost` for USD. The credential differs. Console organizations send an Admin API credential, and Enterprise organizations send a key with the `read:analytics` scope. Some dimensions also apply to only one type; `api_key_id`, for instance, is for Claude Console organizations.

Claude Enterprise customers gain an option for chargeback, the practice of billing spend back to the team that incurred it. For those organizations, the API can break down cost and token usage by claude.ai project and project tag.